Customers of a smart-home assistant built on the Claude API have started complaining that commands naming two rooms at once get misread. Meanwhile the team's tests pass almost entirely, and a recent review of them raised no issues. The developer's workaround is a sticky note listing phrases to try by hand before each release.

The better home for those phrases is the eval, the scored case set used to compare prompts, models and configurations. An eval is best treated as a living suite, whatever an audit finds. That means three habits:

1. New production failure modes become cases, so the two-room commands are added.
2. Saturated items, the ones that no longer separate the systems being compared, are hardened.
3. The judge that grades outputs is re-calibrated when it drifts.

The clean review doesn't change this advice, since it applies to sound evals and flawed ones alike.